What the agent is and when it runs are kept apart in Field monitor, a quickstart for Claude Managed Agents. Rewording how the agent clusters posts, or changing its model, is an edit to the agent definition, which is the markdown file `agent.md`. Moving the run to another weekday, or raising the spending limit, is an edit to the deployment, the file that governs how runs happen. That second file is named `deployment-weekly-field-digest.yaml`.